**Start setup** is the button that begins setup for Claude Tag, which is Claude working in a team's Slack channels. It sits at `claude.ai/admin-settings/claude-tag`, and an admin who began earlier clicks **Resume setup** instead. If the page offers **View setup guide** and **Go to chat** buttons where **Start setup** should be, the signed-in account can't run setup. Running it requires the Owner role in a Claude organization on a Team or Enterprise plan.